**Deleting a Linked billing app: what it does**

Deleting a Linked billing app in the Claude Console is permanent. Linked billing is part of Claude Platform OAuth, a beta service, and lets an app bill requests to customers who linked their organizations to it. Deletion unlinks all of those customers. Requests that bill a customer are refused afterward, every OAuth token is revoked, and the app's client ID stops working. Anthropic sends no email to the app's customers about the deletion, so the developer should notify them beforehand.